**The fix shipped, but nothing changed**

On Monday, Chidi's stdio Model Context Protocol (MCP) server for a game-asset pipeline exited when Claude Code asked whether it supported protocol revision 2026-07-28. He upgraded the server on Tuesday. By Wednesday it still connects on the earlier handshake, and he has started rereading his patch for mistakes.

The patch may be fine. In Claude Code v2.1.323 or later, with the `MCP_PROTOCOL_NEGOTIATION` environment variable unset, Claude Code can skip asking a stdio server about that revision for 7 days, for example after the server exits when asked.

The `auto` value is meant for an upgraded stdio server that still connects on the earlier handshake:

```bash
export MCP_PROTOCOL_NEGOTIATION=auto
```

Chidi shouldn't set `auto` if his session uses channels, servers that push messages into a session, because it can stop channel messages.